**Q: I've worked with LSP for years on editor tooling. Is MCP a similar idea?**

It is, and the resemblance is acknowledged: the Model Context Protocol (MCP) takes some inspiration from the Language Server Protocol. The parallel lies in what each one standardizes for its ecosystem. The Language Server Protocol standardizes how support for programming languages gets added across a whole ecosystem of development tools. MCP does something similar for the ecosystem of AI applications, where it standardizes how additional context and tools are integrated.

Your mental model should carry over at that level. Swap "development tools" for "AI applications" and "programming language support" for "additional context and tools", and you have the purpose of MCP.